A negotiator can give ground on points that help but are not essential. Insurance certificate requirements, small improvements to definitions and preferences about notice periods fit that description, and so does the preferred governing law, provided the alternative on offer is acceptable. Items like these, which can be conceded strategically, make up Tier 3 of the Negotiation Priority Framework, called Nice-to-Haves (Concession Candidates), in the `/review-contract` skill of the Legal plugin in Anthropic's knowledge-work-plugins repository.